Priya runs two long, non-interactive Claude Code jobs on a Linux build machine. From her terminal session she asks Claude to check how each job is going, but Claude can find only one of them.

She is using cross-session messaging, which lets Claude pass text from one of her Claude Code sessions to another. It needs v2.1.224 or later on macOS and Linux, or v2.1.234 or later on native Windows. A `claude -p` session binds an inbox socket, the endpoint where messages arrive, just as an interactive session does. A long-running `-p` worker can therefore receive messages and appears in the agent listing.

The missing job was started in bare mode. Claude Code doesn't bind the socket in bare mode, so that session can't receive messages and stays out of the agent list. To reach that worker, Priya starts it without bare mode.